Priya manages the engineering tools budget at a logistics company on a Claude Team plan. Her developers run Claude Code on their own machines and sometimes check on those sessions from somewhere else. She wants to know whether she can insist that this remote access come only from a device that has been verified.

She can, through Trusted Devices, which Anthropic announced on June 25, 2026 as a beta feature. It lets admins on Team and Enterprise plans require a verified device for Remote Control in Claude Code. Remote Control is the way members view or steer local Claude Code sessions remotely. Priya's Team plan is one of the two account types that the announcement lists, the other being Enterprise. An Owner of the organization enables the requirement by switching on Require trusted devices in Organization settings > Capabilities > Remote sessions.